Scope-limited reach or organization-wide reach: an admin credential has one or the other, depending on where the organization is managed. For an organization in the Claude Console (`platform.claude.com`), reach extends to the whole organization, through either an `org:admin` token or a Console Admin API key. For one in Claude Enterprise (`claude.ai`), a program gets only what the key's scopes permit, and that credential is the Enterprise Admin API key.